An administrator at a language-learning company has granted all the bucket-related permissions in a hand-written IAM policy and asks what else the setup engineer needs at the organization level.

A custom policy for Enterprise Frontier Safeguards (EFS) setup, in beta on Claude Platform on AWS, also needs four `aws-external-anthropic` actions on `Resource: "*"`:

* `GetAccountPrograms` shows what Anthropic has approved for your organization.
* `GetAccountWorkspacePolicy` shows your organization's policy for new workspaces.
* `UpdateAccountWorkspacePolicy` changes that policy.
* `UpdateComplianceSettings` changes the Compliance API setting.

The last action controls a setting that EFS depends on. Turning on EFS also turns on Access Transparency for the workspace unless it's already on. If the Compliance API is off, Access Transparency can't turn on, and Anthropic refuses the save.